**Survey data that a prompt alone is protecting**

"Never modify anything in the survey folder" appears three times in the system prompt of a hiking-map app's trail-description agent. The agent runs on Claude Managed Agents (beta) with a self-hosted TypeScript worker, and the elevation files sit in `/workspace/survey`, inside its working directory. The developer wants the tools themselves to enforce the rule.

`AgentToolContext`, the execution context that defines the worker's path policy, has an option for this: `readOnlyRoots` in TypeScript, `read_only_roots` in Python and `ReadOnlyRoots` in Go. List `/workspace/survey` there, and the `write` and `edit` tools refuse any path under that directory.

The setting names those two tools and leaves a gap. The confinement is not a sandbox, and the `bash` tool is not bound by it, so this option does not stop a shell command from changing the survey files.